At a translation agency, every job begins with the same clicks: pick the current-jobs folder, then confirm that it is trusted. Tomás, who manages the laptops, wants that folder ready from the start and the glossary folder open for lookup only.

In Claude Desktop on 3P (third-party), each entry of the managed key `allowedWorkspaceFolders` has three attributes that cover this:

```json
{
  "allowedWorkspaceFolders": [
    { "path": "~/Jobs", "isDefaultSelected": true },
    { "path": "~/Glossaries", "mode": "ro" }
  ]
}
```

The `path` string is required. It is an absolute folder path, which may start with `~` for per-user expansion, and subfolders are included. The optional boolean `isDefaultSelected` shows the folder as a chip on the new-task page and skips the trust prompt, though users can remove the chip. The optional `mode` is `rw` or `ro`. With `ro` Claude can view but not change the folder; in Code this mostly limits file tools, not shell commands.